**If I set a value in `external_user_details` on a Claude Platform user profile, can I blank it out afterward?**

No. Once a value is in `external_user_details`, you can replace it with another value later, but you can't clear it.

That shapes how you should create user profiles, the records that represent your end customers to Anthropic. When you don't know a value, leave the field out instead of sending a placeholder. Say you haven't learned a customer's `entity_type` or `onboarded_at` yet. A filler value there could only ever be overwritten, never removed, so omit those fields. They are optional, and the profile can be created without them.